**Q: I've reviewed code for years, and the hard part is a batch landing on someone with no context. Am I right that the Claude Code team has Claude write an explainer for this and then throws it away after merge?**

Yes, sometimes it does exactly that. Kevin Martin's December 16, 2026 article on the Claude Code team's use of Artifacts calls it a review brief: an artifact Claude builds to explain a batch of changes posted for review. The brief introduces those changes from first principles, because the reviewer often has little or no context. Once that batch merges, the artifact is discarded, which makes it one of the team's ephemeral, or short-lived, artifacts.